**Design note: long Claude API responses in a Python service**

*Context.* A service generates long outputs through the Claude API Python SDK with `model="claude-opus-5-6"` and `max_tokens=64000`. It shows no live text and needs only the finished message.

*Decision.* The service streams every request through `client.messages.stream()` and takes the result from `get_final_message()`. This gives timeout protection with no per-event code.

*Reasoning.* Idle connections drop, so the SDK will not send a non-streaming request that it estimates will run past roughly 10 minutes. A large `max_tokens` without streaming therefore raises `ValueError`. Besides `messages.stream()`, there are two other ways past that guard: `stream=True` on `messages.create()`, and an explicit `timeout` override. The raw `stream=True` form was set aside because it does not accumulate a final message, which is the one thing the service wants.

*Failure handling.* A single `try` encloses the whole `with client.messages.stream(...) as stream:` block, with three handlers in this sequence:

1. `anthropic.APIConnectionError` means the connection was lost, and the service retries.
2. `anthropic.RateLimitError` means the request was rate limited, and the service waits before retrying.
3. `anthropic.APIStatusError as e` covers other API errors, and the service records `e.status_code`.

*Interruptions.* When a stream breaks off partway, whatever arrived may be only part of the response. The service treats such content as partial and does not store it as a finished result. It also sets timeouts chosen to fit its own workload.